Prompt caching on the Claude Platform bills repeated context as cache reads instead of at the input price. Anthropic estimated its value at default effort, the setting that trades cost for intelligence, by re-pricing recorded token counts from a 478-problem subset of the SWE-bench Pro coding benchmark. Without caching, Claude Opus 5.5 at its default, `medium`, would cost 3.3 times as much. For Claude Sonnet 5.5 at its default, `high`, the multiple is 3.1, with cache reads priced at $0.10 USD per million tokens.